A user who wants to move chats and projects to a new computer may open Settings in Claude Desktop on third-party (3P) and find nowhere to start an export. The remedy is to ask an administrator to switch export and import on, since both settings start out off. That request applies in two cases: Settings lacks the **Import & export** page entirely, or the page exists without its **Export…** button.